**How soon after applying the unified HIPAA configuration can staff use patient data in Claude Code cloud sessions?**

Not immediately. Keep protected health information (PHI) out of newly covered features until every confirmation check that applies to you passes.

For cloud features on a Claude Enterprise plan, the check has two parts. At least one hour must have passed since the configuration was applied, and an Owner must have turned on the specific feature you plan to use. Applying the configuration doesn't turn any cloud feature on.

The other checks still count. Organization settings > Data and privacy should show the unified HIPAA configuration as applied, and Claude Code (local mode) and Claude Desktop each have their own check after a restart.